**Address ranges that `/login` accepts for a Claude apps gateway**

Claude Code's `/login` checks where a Claude apps gateway's hostname or IP address points and requires that it resolve only to private addresses. The accepted ranges are:

- RFC 1918 and link-local ranges
- CGNAT, `100.64.0.0/10`
- IPv6 ULA, `fc00::/7`
- loopback

An organization whose internal network is numbered from public IPv4 space that it owns can declare those blocks, and `/login` then accepts a gateway located there.